`context.active()`, `headers` and `defaultTextMapSetter` are the three arguments, in that order, to `inject` on a `new W3CTraceContextPropagator()`. The call puts the active OpenTelemetry span's trace context into the request headers. TypeScript code needs it when it reaches the Claude API over raw HTTP or through another client, without the Anthropic SDK. The packages involved are `@opentelemetry/core` and `@opentelemetry/api`.

```typescript
import { context, defaultTextMapSetter } from "@opentelemetry/api";
import { W3CTraceContextPropagator } from "@opentelemetry/core";

const headers: Record<string, string> = {};
new W3CTraceContextPropagator().inject(context.active(), headers, defaultTextMapSetter);
```